A HubSpot pipeline stage object has four fields: `id`, `label`, `displayOrder` and `metadata`. The content of `metadata` depends on the object type. For deals it is `{probability}`, and for tickets it is `{ticketState}`, whose value is `OPEN` or `CLOSED`. The HubSpot plugin's API reference in `anthropics/claude-tag-plugins` states that the stage's `id`, not its `label`, is what gets written into a record's `dealstage` or `hs_pipeline_stage` property.

```
id, label, displayOrder, metadata
metadata for deals:   {probability}
metadata for tickets: {ticketState}
```